**Questions administrators ask about leaving people out of Inference hooks**

Inference hooks, a Claude Enterprise feature, hold prompts and tool calls until the organization's AI security server returns an allow or deny verdict. These answers cover exclusions.

*Where are the role controls?*
They are in the **Who is inspected** section of the Inference hooks settings page. A single switch, **Limit by role**, controls that whole section. When you turn it on, the **Inspect** setting begins at **Everyone except excluded roles**; the other choice is **Only selected roles**.

*Is anyone skipped before I change something?*
No. The exclusion list starts empty, so every governed request is inspected. The exception is an organization that has set **Inspect** to **Only selected roles**.

*Why is a built-in role missing from the selector?*
The **Select roles to exclude** selector offers only custom roles that your organization created.

*I assigned someone an excluded role, and they are still inspected. Why?*
The assignment takes effect only when the member is set to **Custom roles**. Also note that exclusion covers a user's interactive sessions.

*Do excluded members still have uploads checked?*
They don't. With **Check files** (beta) on, a member who is left out gets no file check, and the organization's file size limit doesn't apply to that member.

*Who can edit the list, and is there a record?*
Editing exclusions takes identity management permission. Each edit appears in the organization's Activity Feed as a role permission change, either `rbac_role_permission_added` or `rbac_role_permission_removed`. The feed also records changes to **Inspect** and to the inspected roles.